After months away from a project, Oksana updated Claude Code and reached for the shortcut she once used to pull reviewers' remarks on her GitHub pull request into the session. It no longer did anything useful, and she wondered if her setup was broken.

Nothing was broken: the `/pr-comments [PR]` command was removed in Claude Code v2.1.91. The replacement is to ask Claude directly to view the pull request comments, in an ordinary message such as "show me the comments on my pull request."

On versions before v2.1.91, `/pr-comments` fetched and displayed the comments from a GitHub pull request. It detected the pull request for the current branch automatically, or accepted a PR URL or number as its argument, and it required the `gh` CLI.